Only self-hosted Managed Agents under Legacy ZDR escape the rule that live response previews in Claude Managed Agents are ineligible for Zero Data Retention (ZDR). Because a session is a stateful resource, its transcript is kept until you delete it. The previews are offered in beta on Claude Models on Google Cloud (Anthropic managed), Claude Platform on AWS, Amazon Bedrock and the Claude API, under the `managed-agents-2026-04-01` header. The feature's name is event deltas.